# Worked example: one folder policy, three Code sessions on Windows

An administrator gives Windows devices running Claude Desktop on 3P (third-party) these managed keys, and WSL sessions are allowed:

```json
{
  "allowedWorkspaceFolders": [{ "path": "~/src" }],
  "blockReadsOutsideWorkingDirectories": true
}
```

`autoModeEnabled` is unset, so Auto mode, where Claude decides which actions need approval, is offered in Code only and new Code sessions normally start in it. Its checks send details such as folder paths and a user name to the provider, and any gateway must forward the check and its result.

**Directly on Windows.** Claude Code's sandbox does not run. If Claude Code spots a shell read in user folders it asks, unless Auto mode's check runs on Anthropic's API and decides. What a script or program reads is invisible to it.

**In WSL.** Desktop checks the list inside the distro, where `~` also means the distro user's home. Both bubblewrap and socat must be there for the session to start. In the sandbox, most shell reads in user folders are refused. The Windows drives under `/mnt`, otherwise readable, are hidden apart from listed `/mnt` folders, though users can re-open them.

**In WSL with managed settings in the distro.** Those settings replace Desktop's session settings, as would Claude Code's server-managed settings or a Windows policy with `wslInheritsWindowsSettings`. The session can run unsandboxed, with or without the two programs, and shell commands can read the drives and write outside `~/src` without a prompt in Auto or bypass mode. With `parentSettingsBehavior` set to `merge` there, Desktop's settings stay, but the distro's settings can undo them.